A landscaper has a fuel purchase, a small snack run and a monthly automatic phone payment in her books, none with a document attached. Which ones need paperwork before she closes the month?

The month-end-prep skill in Anthropic's Small Business plugin sets the rule in its receipts check. It applies to each expense above 25, in the business's currency, with no attached document, so a snack run of 25 or less falls outside it. For the others, the skill tells Claude to look for a receipt file whose amount is within ± 0.50 and whose date is within 3 days. A match is noted as "receipt on file." No match is flagged as "missing receipt."

Claude lists the missing ones. She can supply the fuel receipt, or mark an item "receipt not required," which suits a recurring auto-pay with no receipt.